Rafael builds software for a tutoring company, and his team wants students to attend video lessons inside the company's own website, in a frame on the lesson page. He needs to know where to start and which browser rules will affect the work.

The Zoom plugin, a partner-built Claude plugin in Anthropic's knowledge-work-plugins GitHub repository, has a use-case guide for this, titled "Web SDK Embedding." It explains how to configure a web application to embed the Zoom Meeting SDK or Video SDK in iframes, which are frames that load one page inside another. Its scope covers iframe setup, CORS headers and cross-origin requirements. For the work itself, the guide lists two of the plugin's skills as needed: zoom-meeting-sdk (Web) and zoom-video-sdk (Web).